**Closing all personal Claude accounts on a company domain**

An organization may find that employees still hold personal Claude accounts under the company's domain after single sign-on (SSO) is enabled. A user who has been added to the SSO application can close their own personal account and bring over what can move, but that covers one person only. When the goal is to close every personal account on the domain, Claude Enterprise plans offer a way to do it: the organization claims and migrates the accounts on its domain.